**Claude just asked to call one of my tools inside a message thread. What goes in `messages` on my next request: the whole history, or something smaller?**

Something much smaller. On a Claude API message thread (beta), a continue request carries only the messages that are new since the previous response. The server already holds the earlier conversation, including Claude's reply with the `tool_use` block.

The new messages usually begin with a `user` message. After a tool call, that message holds the `tool_result` blocks that answer the `tool_use` in the previous response. In an ordinary chat turn, it holds the user's next input instead. Either way, set `"thread": {"type": "continue", "previous_message_id": "<previous id>"}` with the `id` of the response you are answering.